**Worked example: a month with legal-builder-hub**

Consider an in-house commercial lawyer who has finished the cold-start interview of the legal-builder-hub plugin, from Anthropic's anthropics/claude-for-legal repository. The interview produced a practice profile, a short record of her practice and preferences.

*At setup.* The cold-start-interview skill has Claude ask whether she wants nudges from `/legal-builder-hub:related-skills-surfacer` on or off. She turns them on. That command recommends skills worth trying based on recent activity in her other plugins, and nudges her when she is doing something the community has a skill for.

*A week in.* One skill's output feels off. The interview's closing note says this usually points to a position to tune, and that a request in the form "change my escalation threshold to Y" or "update my playbook to prefer X" will have the relevant skill write the change. She makes such a request in her own terms.

*Two weeks in.* She runs `/legal-builder-hub:auto-updater`, which shows which of her installed skills have newer versions in their source registry. She also reconsiders her update preference, notify vs. manual, one of the settings that the skill lists as most commonly tweaked later.

*A month in.* Her work has shifted to include product matters, and the recommendations feel off. The skill's advice is that the profile is usually the fix, so she widens its scope by adding a second practice type. Scope is another of the commonly tweaked settings, as is the list of watched registries, where sources can be added or dropped. The closing note's claim is that the profile gets better as the plugins are used.